**Q: I exported Claude Office add-in data on a Mac. How is the folder organized, and why does one site name end in `_8443`?**

The macOS script in the `claude-for-msft-365-install` plugin, `scripts/export-addin-data.sh`, groups the export by Office app first, such as `Excel`, because each app has its own sandbox and keeps separate history. Inside each app folder is one folder per website, such as `pivot.claude.ai`, holding `claude-chat-history`, `claude-local-skills`, `claude-mcp-gateways`, `claude-memory` and `local-storage`. On macOS local storage is per origin (`scheme://host:port`), so each website gets its own.

The suffix is a port number. A non-default port is kept in the name, as in `addins.contoso.com_8443`, because `:8443` is a different origin and therefore a different store.